`claude plugin list`, `install`, `uninstall`, and `update` treat an unreadable plugin install record differently. The message involved is `installed_plugins.json holds a record under "<id>" that this version of Claude Code cannot read`. Each command presents it as follows:

* `claude plugin list` prints it as a `Note:`.
* `claude plugin install` refuses with `Plugin "<name>" was not installed:` and then the same text.
* `claude plugin uninstall` refuses with `Plugin "<name>" was not uninstalled:` and then the same text.
* `claude plugin update` refuses with `Plugin "<name>" was not updated:` and then the same text.